If the private key of a certificate authority (CA) could be exposed, putting that CA back on a Claude Enterprise MCP tunnel is never allowed, even though doing so is one of two ways to stop failing requests. Replacement is then the remaining way. The failures in question come from revoking a CA, which breaks requests right away on each install that still relies on it.